Lena, a designer working on a telehealth registration page, hears that callers struggle when an agent says "the box under your name." She wants the agent to point at the field so the patient sees it.

In the Form Completion Assistant use case of the partner-built Zoom plugin, found in Anthropic's knowledge-work-plugins repository, this is smart annotation guidance. During a Zoom Cobrowse SDK session, the support agent's annotations appear on the customer's screen to highlight fields and guide the customer. The example styles the highlight with an `.agent-highlight` class, a 2px solid `#0e72ed` border plus a box-shadow:

```html
<style>
  .agent-highlight {
    border: 2px solid #0e72ed;
    box-shadow: 0 0 8px rgba(14, 114, 237, 0.6);
  }
</style>
```

The same use case's quick start sets `allowAgentAnnotation: true` in the SDK settings so that the agent can highlight fields.